A scheduling coordinator has two worries about a new assignment: whether the hearing is really happening on the listed date, and whether any lawyer is free to attend. ABC Legal, a legal document delivery company running Claude Managed Agents, has an agent for each, according to Anthropic's August 2026 customer story. A job-verification agent checks every incoming job against the courts. It navigates a court website in a browser, confirms that the hearing or case is filed appropriately and occurring on the stated date, then adjusts the job based on what it found, flagging jurisdictions, courts and statute-of-limitations timeframes. The Attorney Coverage Agent works the network of attorneys: it checks availability, emails them and reads replies about availability and pricing so that a coordinator can confirm coverage.